**If we point our self-hosted Claude Code runners at Amazon Bedrock, the conversation stops going to Anthropic, correct?**

That isn't how it works. A runner in a Claude Code self-hosted environment (public beta, Team and Enterprise plans) can send model requests to your own cloud account on Amazon Bedrock or Google Cloud's Agent Platform instead of the Anthropic API, which is the default. That changes where inference happens. The conversation itself, meaning prompts, responses and tool results, still goes to `api.anthropic.com` in the session's event stream, which the session's Claude Code process holds open. Keep `api.anthropic.com` reachable from your runners even with Bedrock or Agent Platform configured.